A vendor of internal-wiki software has its own rules for deciding which customer companies get zero data retention (ZDR) on Claude Platform. The developer wonders whether those rules can drive the decision, or whether Anthropic's list of companies is required.

It depends on written approval. If Anthropic has approved the platform's eligibility criteria in writing, the platform applies them to each end customer, meaning each of its own customers. It keeps a record of three things: the criteria, the date, and the result. Without that written approval, the platform gets Anthropic's eligibility list instead.

So the developer first looks for Anthropic's written approval. If it exists, he runs every customer through the criteria and stores those three items. If not, the home-made rules are set aside. This check applies to certain models.